`ooxml/scripts/pack.py` handles step five of the tracked changes workflow in the docx skill of the resume-generator demo (anthropics/claude-agent-sdk-demos). After all batches of changes are complete, Claude uses it to convert the unpacked directory back into a .docx file:

```bash
python ooxml/scripts/pack.py unpacked reviewed-document.docx
```

Here `unpacked` is the input directory holding the edited XML and `reviewed-document.docx` is the Word file that the script produces.